**How to invite people to a Claude Console organization**

The Claude Console, at platform.claude.com, has a Members page where people are added to an organization. Managing members and invitations is reserved for organization Admins, so the person following these steps needs the Admin role.

1. Log in to the Claude Console as an Admin.
2. Open the Members page at platform.claude.com/settings/members.
3. Find the "+ Invite" button in the upper right corner of the page and click it.
4. Type or paste the email addresses into the text box. The box takes up to 50 addresses, and you can separate them with commas or put each one on a new line.
5. Pick the role for the new users from the drop-down.
6. Click "Send Invites."

Either of these layouts is valid input for step 4:

```
ana@example.com, ben@example.com, chloe@example.com
```

```
ana@example.com
ben@example.com
chloe@example.com
```

After the invites are sent, two things happen. Each person you listed gets an invitation by email, and each one shows up on the Members list marked with a "Pending" badge.

Step 5 comes before step 6 because the role is part of the invitation: the Admin decides what role the new users get and only then sends the invites.